`claude-haiku-4-5` is an alias on the Claude API: a convenience name that resolves to a pinned snapshot. The snapshot behind it is `claude-haiku-4-5-20251001`, the dated model ID of Claude Haiku 4.5.

```
alias:            claude-haiku-4-5
pinned snapshot:  claude-haiku-4-5-20251001
```

Model IDs, aliases and pinned snapshots are the ways in which Claude models are addressed. The Model IDs and versioning page of the Claude Platform documentation explains how each of them works.